A skipper logs in to a sailing logbook app in March and again in June, approving lasting access to his Claude account both times. The backend only inserts a token when none is stored, so it still holds the March one, and refreshes now fail.

With signing in with Claude, a repeat sign-in with offline access (the approval that lets the app keep its access) ends the earlier tokens. The March refresh token died in June. The backend should overwrite the stored value and keep only each user's newest refresh token.

That newest token matters a second time. To unlink the skipper from the app, the backend sends it as `token` to the revocation endpoint, `https://auth.claude.com/v1/oauth/revoke`, along with the client ID and client authentication. Signing in with Claude is in beta: endpoints and behavior can change, and it might not be suitable for production use.